**Q: My Claude widget on iOS is using my usage credits. How do I stop it?**

You have two options for a Home Screen widget that Claude made for you in the iOS app, a beta feature on the Pro, Max, and Ultra plans. One is to delete the widget, then check Scheduled for the task behind it, because deleting a widget doesn't stop a task in a project or one you made yourself. The other is to turn off usage credits in Settings > Usage.

Credits come into play once you pass your plan's usage limit. From then on, with credits on, new widgets, changes, answers from Claude, and safety checks draw on them, even with the app closed. Without credits, a widget that asks Claude says "Usage limit reached."